**What do I need before I can use Claude Cowork? I'm on a Windows laptop and currently on no paid plan.**

Your laptop is fine, since Claude Cowork runs in the Claude desktop app for either macOS or Windows. The missing piece is the plan, because Claude Cowork requires a paid Claude subscription. The third requirement is an active internet connection, and it has to stay up throughout the session, so being online only at the start is not enough. In total there are three system requirements for Claude Cowork: the Claude desktop app on macOS or Windows, a paid subscription, and a connection that lasts for the whole session.